**An async result went missing after an API error**

Say an async tool's late result was submitted, the call ended in an API error before any response began, and the next call carried only a new user message. Claude never receives that result unless you pass it a second time. Messages given to a call that fails this early are dropped by the SDK's thread helper, which handles message threads (beta) on the Claude Messages API.